Pick a pod that isn't Ready and read its status when a Claude Enterprise MCP tunnel client on Helm won't connect. Any status other than `Running` calls for the troubleshooting of a rollout that doesn't finish. A `Running` pod can be tested from inside its `tunnel-client` container:

```bash
kubectl -n mcp-tunnel exec <pod> -c tunnel-client -- \
  /tunnel-client doctor --config /etc/tunnel-client/config/tunnel-client-config.yaml
```

The failing check in the output is what you repair. An install under another name substitutes it for `mcp-tunnel`, and a research preview tunnel must be on release 3.0.0 or later. The subcommand doing the work is `doctor`.